Porting a threaded chat from Python reveals a gap in one language. Python's `client.beta.messages.thread(...)` helper (`anthropic` 2.2.0 or later) creates, continues and replays a message thread, the Claude Messages API beta that keeps a conversation briefly on the server. A port to Rust finds no equivalent to call. The feature is still reachable there, since the Anthropic Rust SDK supports the `thread` request parameter, though it comes without a helper.